`@anthropic-ai/sandbox-runtime` is the package that the Claude Code sandbox looks for on the user's PATH, starting with Claude Code 2.1.345. One symptom to watch for after this change is Java tools losing the network. If that happens, the remedy is to reinstall the package with this option:

```
--prefix ~/.npm-global
```